Before his weekend class, a volunteer teacher prepares notes on a passage. He needs the Arabic wording to be right, a translation his students can follow, and commentary explaining the meaning. His worry is where an AI tool's answers would come from.

The Quran.ai plugin in the Claude marketplace addresses that point in its listing. It says that the plugin grounds responses in verified Arabic Quran text, translations and authentic tafsir, the term for commentary that explains the Quran. According to the listing, this material is drawn directly from the canonical sources of two sites, quran.com and quran.org.

Those three kinds of material match the three parts of his notes: the text, its translation and its explanation. The words "verified" and "authentic" are the listing's own description of the Arabic text and the tafsir.